**Preventing scope creep with Claude Code**

Scope creep can be prevented and code quality maintained, Anthropic says, when new requirements are added bit by bit, and only after the core functionality works and has been tested. Each addition follows the same order: Claude Code writes the tests, then the feature. In the command-line workflow this means running "write tests for user registration" and then "implement the registration logic to pass these tests" in place of a single huge "build everything" request. Anthropic's guide on scaling agentic coding covers this under "Expand scope gradually" and "Use Claude Code's iterative nature."